Before his volunteers start adding tools to Claude, Tobias, who coordinates a community choir, wants to know who is behind a website plugin one of them found and whether anyone has checked who that developer is.

The plugin is WeInc, and its page in the Claude marketplace answers both questions. The "Made by" field names WeInc as the maker. The "Developer tier" field reads Verified, and the listing explains the label this way: "Verified plugins come from developers whose identity Anthropic has verified."

So Tobias can tell his volunteers that the plugin is made by WeInc and that Anthropic has verified that developer's identity. The wording concerns the developer's identity specifically. The listing also places a "Learn more" link beside the explanation for anyone who wants further detail on the tier.